A filter on `session.id`, `agent.surface`, or `agent.vendor` in Claude for M365 traces will never match an `agent.subagent_stream` span, which lacks those attributes. It also lacks `user.email`, `user.bucket`, `user.account_uuid`, and `organization.id`, the identity attributes added under a Claude account or Claude for Government sign-in. Four span types do carry the first three always, and the identity set under those sign-ins, which makes each one filterable by itself: `agent.query`, `agent.stream`, `agent.tool_execution`, and `agent.compaction`.